A high school teacher has about thirty slide decks and worksheet templates on claude.ai/design, and she has been opening them one by one to bring them over. She also belongs to two Claude organizations.

Claude can move several standalone Claude Design projects at once. She opens the Artifacts page in Claude on the web, first making sure the right organization is selected. Then she clicks "Move" in the "Claude Design lives here now" banner, or "Move your projects" above her list. Most people get a list of their own projects, templates, and design systems to choose from.

If neither button shows, she opens the Claude Design menu with the "…" button on the Design tile and chooses "Move from standalone…" or "Move." With no Design tile, the "…" button is at the top right of the page.